**Decision guide: is an adverse event a SUSAR under the clinical-trial-protocol skill?**

A SUSAR is a Suspected Unexpected Serious Adverse Reaction. In the clinical-trial-protocol skill from Anthropic's life-sciences GitHub repository, an adverse event is a SUSAR when it is serious, related and unexpected, and it then requires expedited reporting to the FDA and the IRB (institutional review board). All three questions below must be answered yes.

**Is it serious?** The skill defines a serious adverse event (SAE) per 21 CFR 312.32 for drugs or 21 CFR 812.3(s) for devices. One criterion is enough: the event is a death, is life-threatening, involves a new or prolonged hospitalization, causes persistent or significant disability, is a congenital anomaly or birth defect, or is an important medical event requiring intervention. Leave out planned protocol hospitalizations, elective procedures and social admissions. Do not answer from the severity grade, because severity and seriousness differ: a Grade 1 (mild) reaction that requires hospitalization is an SAE.

**Is it related?** The investigator rates the event's relationship to the study intervention as Not Related, Unlikely, Possible, Probable or Definite, and documents the rationale. An investigator who is uncertain uses "Possible" or "Probable." For reporting, the ratings Possible, Probable and Definite mean related, while Not Related and Unlikely mean unrelated.

**Is it unexpected?** Check the Investigator's Brochure, the device labeling or IFU (instructions for use), Protocol Section 3.3 and the FDA-approved labeling. An event listed in one of these is expected. It is unexpected when it is not listed, or when it occurs with greater severity, with greater frequency or in a different body system than listed.